Every time the Claude app changes, the training team at an insurance broker scrambles to redo its screenshots. Marcus, the desktop administrator, wants new versions to keep arriving by themselves, only some days after everyone else gets them.

In a third-party (3P) deployment of Claude Desktop, the release channel controls this. The key `releaseChannel` has the default value `stable`, where devices take each release as it rolls out. Setting `releaseChannel` to `staggered` moves devices to the slower channel, which typically trails `stable` by 7-14 days. Fixes, including security fixes, arrive later there too.

Marcus should check how each machine got the app. `releaseChannel` has no effect on Linux or on installs from the Microsoft Store, so those devices won't slow down. On Linux, new versions of the standard package arrive through apt.